**Q: My code breaks whenever the reply from Claude has a slightly different shape than I expected. Is there a Claude API feature where I decide the shape up front?**

Use structured outputs. With this Claude Platform feature, you send a JSON schema (a description of the fields and types you want) along with the request, and the response follows that schema. You define the shape before the call, so your code knows which fields to read afterward.

In the Python SDK, the shape can be written as a Pydantic model and passed to `client.messages.parse()` through the `output_format` parameter. A request to `claude-opus-5-6` with a model holding `category: str` and `sentiment: str`, for instance, asks for JSON with those fields. The feature is stable and works with supported models such as `claude-opus-5-6`, `claude-sonnet-5-6` and `claude-haiku-5-5`.